**Up to 24 hours before the numbers settle**

Allow as long as 24 hours for usage data to show up, though within 4 hours is typical. Widening the window to compensate backfires: a long range risks a timeout, and it mixes in traffic sent before your code attached user profile IDs, the `uprof_` values that identify end customers. These limits belong to the usage report grouped by `user_profile_id`, offered through the beta Usage and Cost Analytics API on the Claude API and Claude Models on Google Cloud (Anthropic managed).